An hour before a conference session, a data engineer is fighting `uv sync` in a fresh clone of tau2-bench, Sierra's agentic tool-use benchmark. The failure names a package from an optional feature he never planned to install.

The τ-bench setup guide for Anthropic's "Picking the Right Model" workshop describes the cause. `uv` builds a universal lock, meaning one resolution across the full `requires-python` range and all optional extras. A single broken dependency anywhere in `pyproject.toml` therefore breaks `uv sync`, even when it belongs to an extra that would never be installed.

The guide calls plain pip much more forgiving and recommends it as the fallback if the uv problems get hairy. From inside the clone, that means a fresh virtual environment:

```bash
python3 -m venv .venv
source .venv/bin/activate
pip install -e .
```